**Q: How long is too long for CLAUDE.md? Ours is around 350 lines and still growing.**

The rule of thumb for Claude Code is to keep CLAUDE.md, the file of persistent project context that loads in every session, under 200 lines. Yours is past that, and there are two places to move the excess.

Reference content can go into skills, which load on demand instead of every session. API documentation that Claude needs only occasionally is a typical candidate. Other instructions can be split into `.claude/rules/` files, which suit language-specific or directory-specific guidelines and can be scoped to file paths. What stays in CLAUDE.md is the core: conventions, build commands, and project structure.